**How do I retire an identity provider we registered for workload identity federation?**

*We no longer use one of the external identity providers that our organization registered with the Claude API. Which call retires it?*

Use the Archive Federation Issuer endpoint. A federation issuer is the Claude API's record of an external OIDC identity provider that your organization trusts, and this call archives that record:

```
POST /v1/organizations/federation_issuers/{federation_issuer_id}/archive
```

Replace `{federation_issuer_id}` with the ID of the issuer. The request must carry an OAuth access token with the `org:admin` scope, because Admin API keys are not accepted. It is rejected with a 400 while any live (non-archived) federation rule still references the issuer, so archive or recreate those rules beforehand.